**Who decides how long Claude Opus 4.7 thinks, me or the model? And is the setup identical on the newer models?**

The model decides, and you steer it. Claude Opus 4.7 uses adaptive thinking, in which the model chooses how much to think and the effort parameter influences that choice. The older approach is extended thinking, a manual mode on earlier models that is controlled through `budget_tokens`.

The current lineup is adaptive throughout, with two different labels:

| Thinking label | Models |
| :--- | :--- |
| Adaptive | Claude Opus 4.7, Claude Haiku 5.5 |
| Adaptive (always on) | Claude Fable 5.2, Claude Opus 5.6, Claude Sonnet 5.6 |

Moving from Claude Opus 4.7 to Claude Opus 5.6 therefore takes you from "Adaptive" to a model where adaptive thinking is always on.